A university course coordinator asks Claude in Slack for class timetables every morning, and it works. When she asks for room bookings from the same campus system, Claude reports HTTP 403: "request blocked: this credential lists allowed API paths, and this path is not under one of them or could not be read safely".

The campus system is connected as an authorization server in Claude Tag's federated agent access, and the connection has a list of **Allowed API paths** that limits where its credential is used. The message has two possible causes. The request's path may not be under any of the listed paths, or it may contain something that **Allowed API paths** can't contain. To tell which applies, the admin compares the path Claude used with the **Allowed API paths** in the organization's own records.